**Attaching a terminal to a running Managed Agents session**

A Claude Managed Agents session is a running piece of agent work with a transcript of messages and tool calls. The ant CLI, Anthropic's command-line tool, can attach your terminal to a session that already exists through `ant beta:sessions connect`. Once attached, the CLI loads the transcript so far and keeps following it live while the agent works. The connection also lets you act: you can send the agent a message, interrupt it, or allow or deny a tool call that is waiting for approval.

The command is available in version 1.32.0 or later of the ant CLI, so an older installation has to be updated first.

Its argument is the ID of a session in your workspace:

```bash
ant beta:sessions connect sesn_011CZkZAtmR3yMPDzynEDxu7
```

There are three places to find that ID: the response returned when the session was created, the output of `ant beta:sessions list`, and the Claude Console.

On screen, the terminal view presents the conversation as it happens. Messages and tool calls appear live, and every tool call is shown with how long it took and how it turned out. A status bar reports one of three states: running, idle, or waiting for your approval. When the session is `terminated` or has been deleted, the view becomes read-only.

Leaving the view does not end the work. Ctrl+C detaches the terminal, as does Ctrl+D when the input line is empty. The session carries on without you, and the next time you connect, the CLI loads its full history, including whatever happened while you were away.